The certificate software at a textile mill can produce RSA keys and nothing else. Its developer wants Claude to read loom production counts from an internal tool and intends to issue the server's certificate in-house, but fears the old software rules that out.

It doesn't. An MCP tunnel in Claude Enterprise has a certificate option named **Your own server certificate**, and under it the key of the certificate authority (CA) may be RSA or ECDSA. An RSA key must be 2,048 bits or larger, so a 3,072-bit root qualifies and a 1,024-bit root does not. The root must still be private, self-signed and dedicated to the tunnel. The allowance is specific to this option: **Your own CA** takes ECDSA only, with no passphrase. If the mill later gains ECDSA tooling, ECDSA P-384 is the choice for a new CA.